Consider three Claude Platform user profiles. The first has a restriction and a ban open together, so it reads `banned`. The second has two open restrictions and no ban, which yields `restricted`. The third shows no open action from Anthropic and reads `unrestricted`, yet a request carrying its ID can still be refused for a reason that the enforcement fields don't show. The field that holds each of these one-value summaries is `enforcement_status`.